Can a chat application insert new system instructions at turn twenty? With Claude Sonnet 5 it cannot, and through Amazon Bedrock's Converse API it cannot on any model. Bedrock's InvokeModel API allows it on a reduced list that omits ARN-versioned models and older Mythos models. Claude Haiku 5.5, Sonnet 5.5, Sonnet 5.6, Opus 4.8, Opus 5, Opus 5.5, Opus 5.6, and the 5, 5.1 and 5.2 versions of both Fable and Mythos accept it. The feature, mid-conversation system messages, has GA status on Microsoft Foundry, Vertex AI, Bedrock, Claude Platform on AWS and the Claude API.